Jonas, a mobile developer, saved a diff that Claude had proposed in VS Code, expecting the save to accept it. A notification told him the save was refused.

The VS Code extension in Claude Code 2.1.331 changed this behavior. Saving a proposed diff accepts it only after you click or type in its proposed side, the right one. A notification says when a save is refused, or when a close with Save applies nothing. Jonas clicks into the right side and saves again.

Diffs from a terminal session changed too. They now open without moving keyboard focus, and beside a file with unsaved changes. To answer one, Jonas clicks Accept or uses the terminal.